# Code review: porting a thread archive script to Claude Platform on AWS

A teammate moved a shell script that archives a Managed Agents (beta) session thread, an execution thread within a session, to Claude Platform on AWS. The draft changed only the host:

```bash
curl https://aws-external-anthropic.$AWS_REGION.api.aws/v1/sessions/$SESSION_ID/threads/$THREAD_ID/archive \
    -X POST \
    -H 'Content-Length: 0' \
    -H 'anthropic-version: 2026-10-21' \
    -H 'anthropic-beta: managed-agents-2026-04-01' \
    -H "Authorization: Bearer $ANTHROPIC_API_KEY"
```

**Comment 1: authentication.** The bearer API key is the Claude API pattern. The Archive Session Thread example for AWS uses SigV4 signing: `--aws-sigv4` names the region and the service `aws-external-anthropic`, `--user` supplies the access key ID and secret, and `x-amz-security-token` carries the session token.

**Comment 2: workspace.** The draft never says which workspace it targets. The AWS example names it in the `anthropic-workspace-id` header.

**Comment 3: the length header.** `Content-Length: 0` appears in the bodyless examples for the Claude API and for Google Cloud (Anthropic managed), but not in the AWS one. Remove it to match the AWS form.

**Comment 4: keep these lines.** `anthropic-version: 2026-10-21` and `anthropic-beta: managed-agents-2026-04-01` are already right, since the examples on all three platforms send those same values.

The revised command:

```bash
curl https://aws-external-anthropic.$AWS_REGION.api.aws/v1/sessions/$SESSION_ID/threads/$THREAD_ID/archive \
    -X POST \
    -H 'anthropic-version: 2026-10-21' \
    -H 'anthropic-beta: managed-agents-2026-04-01' \
    --aws-sigv4 "aws:amz:$AWS_REGION:aws-external-anthropic" \
    --user "$AWS_ACCESS_KEY_ID:$AWS_SECRET_ACCESS_KEY" \
    -H "x-amz-security-token: $AWS_SESSION_TOKEN" \
    -H "anthropic-workspace-id: $ANTHROPIC_AWS_WORKSPACE_ID"
```